SEP-2260, the Model Context Protocol (MCP) proposal created 2026-02-16 that associates server requests with a client request, required no changes from client implementers. Its reasoning was that clients should already handle sampling (LLM assistance for the server) and elicitation (user input for the server) in the context of their own outbound requests. It also noted that a client which currently supports out-of-band requests has the potential to simplify its implementation.